**Fallback credit is in beta on Microsoft Foundry and the Claude API. So tokens are interchangeable?**

*Both list the feature, so I assumed a token from one redeems on the other.*

Support on both platforms doesn't make the token portable. Fallback credit (header `fallback-credit-2026-07-01`) gives a refusal a token that you redeem by retrying on another model, and the redemption has to happen on the platform that issued it. A Foundry token sent to the Claude API, or the reverse, returns a 400 `invalid_request_error`:

```text
fallback_credit_token: was issued on a different platform
```

Decide which matters more to you. To keep the credit, send the retry to the platform where the refusal happened. To stay on the other platform, leave the token out of the request.